A food truck owner sends a photo of his tacos for a promotional post and wants to be sure it actually appears in the design rather than some stock picture.

The canva-creator skill in Anthropic's small-business plugin gives Claude an exact sequence for getting a photo into a Canva autofill image field, the template slot that holds the picture:

1. Upload the photo via `POST /v1/asset-uploads`.
2. Poll `GET /v1/asset-uploads/{job_id}` until `status == "success"`.
3. Extract `asset.id` from the response.
4. Pass that exact ID into the image field.

Claude verifies that every image field has a confirmed `asset.id` before calling `POST /autofills`. The mistake this prevents is not waiting for the upload to finish and passing the upload's `job_id` instead of `asset.id`. In that case the design renders a placeholder landscape in place of the tacos.